**Our Claude Code setup already uses `ANTHROPIC_FOUNDRY_BASE_URL` for our gateway. For Claude Desktop on 3P I'm planning to copy that URL over and delete the resource name, since the URL makes it redundant. Sound right?**

Copy the URL, but keep the resource name. The Claude Desktop on 3P key `inferenceFoundryBaseUrl`, available since version 2.110.0, takes the same value you give Claude Code as `ANTHROPIC_FOUNDRY_BASE_URL`: the full base URL, path included, of a gateway or proxy in front of Azure AI Foundry. `inferenceFoundryResource` is still required when the base URL is set, and it should name the Foundry resource behind the gateway. Use only a gateway or proxy that you run, because requests carry the credential the app would send to Foundry.